**Q: I've managed our Claude Team billing for a while. With chat and Cowork merged, what happens when someone goes past what their seat includes, and can I cap it?**

If your organization has turned on usage credits, Unified Claude work beyond a member's seat allowance is billed at standard rates. Unified Claude is the Team plan feature that joins chat and Claude Cowork in one conversation, and its code and file tasks can consume more allowance than a quick chat. Billing runs up to any organization-wide spend limit you set in Organization settings > Usage, so that limit is your cap. Per-member limits are also available, though only for some organizations.